Reaching a spend limit that you chose yourself looks different from reaching the usage tier's monthly cap on the Claude API. The tier cap produces HTTP 429, while your own limit produces HTTP 400 and a message saying when access returns. You do not have to wait for that time, since lifting or deleting the limit restores access earlier. The message begins with `You have reached your specified API usage limits`, or with `You have reached your specified workspace API usage limits` when a workspace limit was reached, and the error type is `invalid_request_error`. One exception is the Claude Code workspace, where a 429 is possible.